Sun-hee supports a hospital software team and has to approve two MCP servers for Claude Code: a remote one reached over HTTPS and a filesystem server that each laptop starts locally. She isn't sure how to identify each.

Entries in `allowedMcpServers` and `deniedMcpServers` are objects with exactly one key:

- `serverUrl` matches a remote server's URL, exactly or with `*` wildcards, and suits HTTP and SSE servers.
- `serverCommand` matches the exact command and arguments that launch a stdio server.
- `serverName` matches the label a user assigned, for either type, exactly and without wildcard expansion.

```json
{
  "allowedMcpServers": [
    { "serverUrl": "https://mcp.example.com/*" },
    { "serverCommand": ["npx", "-y", "@modelcontextprotocol/server-filesystem", "."] }
  ]
}
```

She should avoid `serverName` for limiting what runs, since users choose labels freely and it isn't a security control.